Leaders who use AI for their own executive work, not just sponsor it, were the common trait that Quantium repeatedly noticed among the organizations moving fastest and gaining the most economic value from AI. Justin Spratt of Quantium said in a Q&A with Anthropic that this observation led to a training format in which executives stop asking "should we invest in AI?" and start asking "where do we deploy this next quarter?" The resulting C-suite masterclass is named AI Executive Edge.